Hana is a computer science student tracing a chat bot's code for a class presentation. She can see where a question goes in, but she can't yet explain how the server learns that the answer is ready, or how it knows where to put it.

The Slack × Claude Managed Agents quickstart (`managed-agents/slack` in anthropics/claude-quickstarts) handles this with a webhook. Claude runs to idle in a server-side session on Anthropic infrastructure, and the `session.status_idled` event then arrives at the bridge's `/managed-agents/webhook` route. The route takes three steps:

```
sessions.retrieve → read metadata → chat.postMessage
```

It first calls `sessions.retrieve` to fetch the session. Next it reads the session's metadata, where `slack_channel` and `slack_thread_ts` were stored when the session was created. Finally it posts the reply with Slack's `chat.postMessage`, so the answer appears in-thread.